In Go, a user turn for Claude in Amazon Bedrock (`bedrock-mantle`) is built from the inside out: text becomes a text block, the block becomes a user message, and the message goes into a slice. Two packages are imported, `github.com/anthropics/anthropic-sdk-go/v2` and `github.com/anthropics/anthropic-sdk-go/v2/bedrock`.

```go
client, err := bedrock.NewMantleClient(
	context.Background(),
	bedrock.MantleClientConfig{AWSRegion: "us-east-1"},
)
if err != nil {
	panic(err)
}

message, err := client.Messages.New(context.Background(), anthropic.MessageNewParams{
	Model:     "anthropic.claude-opus-5-5",
	MaxTokens: 1024,
	Messages: []anthropic.MessageParam{
		anthropic.NewUserMessage(anthropic.NewTextBlock("Hello, Claude")),
	},
})
```

Client creation returns an error that the program checks first. The helpers doing the wrapping are `anthropic.NewTextBlock` and `anthropic.NewUserMessage`.